**Why a React Native Zoom Meeting SDK upgrade needs rechecking**

Both the React Native wrapper for the Zoom Meeting SDK and the native SDKs change from one version to the next, so an app that upgrades has points to verify again. That is the stated motive for a set of recommendations and an upgrade checklist written for developers who use the wrapper. They appear under the title "Version Drift Guidance" in the Zoom plugin, a Claude plugin for planning, building and debugging Zoom integrations. The plugin sits in the partner-built folder of Anthropic's knowledge-work-plugins repository on GitHub.